To join a Zoom RTMS media stream for a meeting or webinar, an app needs a WebSocket address and identifiers, and the start webhook supplies them. The address is `server_urls`, shown as `wss://rtms-sjc1.zoom.us/...` in the Zoom plugin for Claude. Beside it sit `rtms_stream_id`, `meeting_uuid`, `meeting_id`, `host_id` and `signature`. All six live in `payload.object`, with `account_id` one level up in the payload, and the shape is the same for both `webinar.rtms_started` and `meeting.rtms_started`.